The recommended memory export prompt is run in another AI service before importing memory into Claude. It asks for every stored memory and all context learned from past conversations in a single code block, each entry formatted as:

```
[date saved, if available] - memory content
```

It covers instructions about how to respond, personal details, projects, goals and recurring topics, tools, languages and frameworks, preferences and corrections, and any other stored context, with the user's words kept verbatim where possible. Entries must not be summarized, grouped, or omitted. After the code block, the service is asked to confirm whether the set is complete.